Student pilots rehearse radio calls in a C# training app where Claude plays the tower. One rule, "use standard phraseology," applies to the whole session. Another, "the runway has changed," should kick in only after the tenth exchange. The developer worries that a rule added late will carry less weight.

In the Claude Messages API, both routes have the same authority. What separates them is when the instruction starts to apply:

- **From the first turn:** the phraseology rule goes in the top-level `system` field. The C# SDK spells it `System`, as does Go, and Ruby spells it `system_`.
- **Partway through:** the runway change goes in a mid-conversation system message, which is an entry in `messages` with `"role": "system"` right after a user turn. It works on supported models only and stays in place in later requests.